A fourth-quarter 2026 trend chart of connector activity crosses two breaks if the organization's Cowork sessions run in Anthropic-managed cloud environments. The Claude Enterprise Analytics API does not restate the undercounted earlier days, so the line can step up while usage stays flat, and before-and-after totals should not be compared. The first break, November 9, 2026, lifts `connectors_used_count`. The second, December 14, 2026, can lift `unclassified_call_count`, `distinct_user_count`, and `distinct_connectors_used_count`.